**The `*` host and refused names in Claude Tag**

`*` matches every host in a domain entry, a Bundle's allow or block entry in the Claude Tag API (beta, Claude Enterprise only). It is permitted only in an allow entry that has no other host:

```json
{
  "match": {"hosts": ["*"]},
  "action": {"type": "allow"}
}
```

The API also refuses two kinds of host: a name with no dot, such as `localhost`, and a wildcard over a top-level domain, such as `*.com`.